"The assistant keeps trying to book me on flights from last year, fails a few times, then gives up." A support engineer at a ticketing company hears this from customers and traces it to the company's Model Context Protocol (MCP) server, which answers bad dates with JSON-RPC code `-32602` and the message "Invalid params".

MCP proposal SEP-1303 (created 2025-08-05, status Final) describes this pitfall. That response is a Protocol Error, which the MCP client catches at the application level, so the explanation never enters the model's context window. The model retries blindly: in the SEP's flight-booking example it sends another past date, and the loop goes on until the task fails.

The fix the SEP puts forward is to report the rejection as a Tool Execution Error, a result with `isError: true` that is forwarded to the model. As a Final SEP it records the accepted design; the current specification holds the authoritative requirements.